"Not asked for", "out of budget", "needs an eval" and "above your cost limit" are reasons of scope or resources that can explain a "not tried" row in the options table, the per-lever record of a measured latency search on a Claude API workload. The cost-limit reason has extra requirements. It must include the price. Where the limit is the default and not one that the user named, it must also say that no extra cost was agreed.